SEO by Markifact is a plugin listed in the Claude marketplace, under the plugins category on claude.com. Its stated job is to let a user track three things from within Claude: search rankings, traffic and indexing. SEO stands for search engine optimization, and the plugin works through a connection that the listing calls Markifact's SEO MCP. The listing opens with the line "Track rankings, traffic and indexing in Claude."